**Which `#[Constrained]` arguments actually reach the Claude API?**

*I've been assuming that everything I write in `#[Constrained]` in the Anthropic PHP SDK ends up as a keyword in the structured output schema. A colleague says only some do. Who's right?*

Your colleague. `#[Constrained]`, the attribute that adds constraints to a property of a structured output class, has five API-enforced constraints: `description`, `format`, `const`, `itemClass` and `minItems`. API-enforced means the SDK sends them in the schema. For `minItems` this covers only the values 0 and 1.

```php
#[Constrained(format: 'email')]
public string $email;
```

Here `format` is part of the schema that the API receives. A second group (`minimum`, `maximum`, `multipleOf`, `minLength`, `maxLength`) is stripped from the sent schema, appended to the field's description, and checked by the SDK against the response.